An operations engineer wrote into her agent's prompt that one particular script must never be run. She wants that rule checked by her own code at a fixed moment, instead of depending on the model to apply it.

Hooks in the Claude Agent SDK for Python fit this need. A hook is a Python function that the Claude Code application invokes at specific points of the Claude agent loop. The caller is the application and not Claude, the model. That separates a hook from a custom tool, which is a Python function offered to Claude for Claude to invoke as needed.

Hooks can provide deterministic processing and automated feedback for Claude. Her rule can become a `PreToolUse` hook that inspects the command and denies it with a stated reason. She passes the hook in the `hooks` option of `ClaudeAgentOptions` and runs the agent with `ClaudeSDKClient`, which enables hooks, unlike `query()`.